**Q: With per-command allow lists in the Anthropic Sandbox Runtime, a second register call for the same id overwrites the first, and unregistering an unknown id is harmless?**

A: Yes to both. Calling `registerCommandNetworkLists` again for an id replaces its list, and `unregisterCommandNetworkLists` is a no-op for an id that has none. `reset()` removes every registration at once. The Anthropic Sandbox Runtime README's example unregisters on two events, `exit` for a child that ran and `error` for one that never started:

```typescript
const child = spawn(wrapped, { shell: true })
const unregister = () => SandboxManager.unregisterCommandNetworkLists(commandId)
child.once('exit', unregister)
child.once('error', unregister) // the child never started
```

In that code, `wrapped` is the result of `wrapWithSandbox` called with the same `commandId`.